**`sandbox` and `srcdoc` for model-written HTML**

An `<iframe>` with a `sandbox` attribute is the only place where model-written HTML is shown on a custom eval or hillclimb page, meaning an extra HTML view built beside `report.html` with the `claude-api` skill. The `sandbox` attribute carries no `allow-` flags at all. The model's HTML goes in the iframe's `srcdoc` attribute and is escaped like any other attribute value.

```html
<iframe sandbox srcdoc="&lt;h1&gt;Model output&lt;/h1&gt;"></iframe>
```